**Excel or Google Sheets: telling spreadsheet sessions apart**

A spreadsheet session from Claude for Microsoft 365 shows `office_agents/excel` in a Compliance API local session (Claude Enterprise), and one from the Claude add-in for Google Sheets shows `office_agents/google_sheets`. The other apps follow suit: `office_agents/powerpoint`, `office_agents/word` and `office_agents/outlook` for Microsoft 365, `office_agents/google_docs` and `office_agents/google_slides` for Google. If the app went unrecorded, no field in the response reveals whether the Microsoft or the Google family produced the session. That case appears as plain `office_agents` in `product_surface`.